# Worked example: starting an MCP weather server on Windows with Python

Priya works on Windows and wants to build the Model Context Protocol (MCP) weather server from the "Build an MCP server" tutorial (docs version 2026-07-28). She first confirms that her Python is 3.11 or higher, which is the minimum. The Python MCP SDK has a minimum as well: 2.4.0.

She installs `uv`, the tool that will set up her project and environment:

```powershell
powershell -ExecutionPolicy ByPass -c "irm https://astral.sh/uv/install.ps1 | iex"
```

Before going further she restarts her terminal so that the `uv` command is picked up. A colleague on macOS or Linux would run `curl -LsSf https://astral.sh/uv/install.sh | sh` and restart in the same way.

In the new terminal she creates the project, activates its virtual environment, adds the SDK and makes an empty server file:

```powershell
uv init weather
cd weather
uv venv
.venv\Scripts\activate
uv add mcp[cli]
new-item weather.py
```

Three of these lines differ for her colleague, who would type `source .venv/bin/activate`, `uv add "mcp[cli]"` and `touch weather.py`.

At the top of `weather.py` she writes the SDK imports and creates the server instance:

```python
from mcp.server import MCPServer
from mcp.server.mcpserver.exceptions import ToolError
from mcp.types import CallToolResult, TextContent, ToolAnnotations

mcp = MCPServer("weather", version="1.0.0", subscriptions=False)
```

The imports come from three modules. The server class is in `mcp.server`, `ToolError` is in `mcp.server.mcpserver.exceptions`, and the result, content and annotation types are in `mcp.types`. Her instance is named `"weather"` and carries the version `"1.0.0"`.